Drivers dispute parking fines through a city app, and a Python job sorts each dispute into a queue. The developer asks Claude for an instant answer with no reasoning first. On one model the call succeeds, and on another it comes back as a 400 error, so he wrapped it in a try block that retries with a different setting.

Guessing isn't needed. The Models API reports, under `capabilities.thinking.types`, which `thinking.type` values a model accepts. A Messages API request that sends a value whose `supported` field is `false` returns a 400 error, so reading the entry before sending prevents the failure.

```python
client = anthropic.Anthropic()
model = client.models.retrieve("claude-sonnet-5-5")

if model.capabilities:
    types = model.capabilities.thinking.types
    print("disabled:", types.disabled.supported)
    print("between_tools:", types.between_tools.supported)
```

A model accepts one of these two thinking-off values or neither. When it accepts neither, lower effort is the way to get faster responses.